`workspace_role` is a body parameter of the Claude API's Add Workspace To Service Account endpoint (`POST /v1/organizations/service_accounts/{service_account_id}/workspaces`). It sets the role the service account receives in the workspace. Its type is `NoBillingWorkspaceRole`, which accepts four values:

- `"workspace_admin"`
- `"workspace_developer"`
- `"workspace_restricted_developer"`
- `"workspace_user"`

The `"workspace_billing"` role is not among them.